**Q: First time migrating between Claude model versions. What order do I do things in?**

Anthropic lays out five steps for testing a newer model before you switch:

1. Find out whether it has data retention requirements.
2. Follow its migration guide. Swapping nothing but the model ID can cause errors.
3. Audit your prompts against the new model.
4. Sweep the effort parameter, which sets how much thinking, tool calling, and self-verification the model does. Both the default level and the amount of thinking at each level can differ from your current model.
5. Put its score and cost per completed task next to those of the model you run today.

Step 5 decides the switch, because a newer model can raise or lower your cost per task.